On a Plugin `content_scan` whose `status` is `errored`, the `reason` field in the Claude Plugins API (Claude Enterprise only) explains why there is no verdict and is not a finding, so read `status` first. `scan_invalid_archive` means rerunning will not help: change the files and store a new version. `scan_did_not_finish` calls for retrying the scan in claude.ai if it offers a retry. `scan_unavailable` calls for reading the version again later, then retrying in claude.ai if offered. Contact support if these steps fail. A null `reason` here means a compliance configuration ruled out the scan.